**Personal Finance in Claude: an overview**

Personal Finance is a feature of the Claude apps that connects Claude to a person's bank, credit card, loan, and investment accounts. Once accounts are linked, balances and spending appear together on one page, and Claude can answer questions about the person's own money.

The feature is in beta and limited to the US. It is offered on the Pro, Max, and Ultra plans, and it isn't available on Free, Team, or Enterprise plans. It runs on Claude on the web, Claude Desktop, Claude for iOS, and Claude for Android. Because the rollout is gradual, a person on an eligible plan might not see it yet.

Access is read-only. Personal Finance can't move, manage, or invest money. It helps a person understand their finances, and it isn't designed to give investment advice.

The connection to each bank goes through Plaid, a network that connects apps to banks. The person signs in to the bank through Plaid, so Claude doesn't ask for or see the bank password. Connecting Plaid is what grants permission to share certain data with Claude. Unlinking a bank stops Claude from reading it, and Claude can also be disconnected at my.plaid.com.

The Personal Finance page is built from widgets that show spending, cash flow, accounts, subscriptions, upcoming bills, and short insights from Claude. A person can add, edit, remove, and reorder them. Questions can be asked in three ways: by typing on the Personal Finance page, by selecting a suggested question, or by asking in a regular chat. "Where did my money go last month?" and "Which subscriptions am I paying for?" are typical examples.